**Following the current user's audio and mute state in the Zoom Video SDK for Web**

To keep a mute indicator accurate, a Zoom Video SDK for Web app watches for an `action` of `'muted'` or `'unmuted'`. A mute comes with a `source` value, for example `'active'` or `'passive(mute all)'`. The same `action` field can be `'join'`, where `type` says whether audio was joined by `'computer'` or `'phone'`, or it can be `'leave'`. All three fields belong to the payload of `current-audio-change`, as shown in the Zoom plugin's event-handling guide.

```javascript
client.on('current-audio-change', (payload) => {
  const { action, type, source } = payload;

  switch (action) {
    case 'muted':
      updateMuteUI(true);
      break;
    case 'unmuted':
      updateMuteUI(false);
      break;
  }
});
```